**Q: I maintain a TypeScript frontend and a typed Python backend. Can Claude Code catch type errors as edits happen, and what does the claude-code-setup plugin recommend for that?**

The plugin's claude-automation-recommender skill has a type-checking pattern for each language. Both use a PostToolUse hook, a command that runs automatically on Claude Code's PostToolUse event.

If `tsconfig.json` exists, the skill recommends a hook that runs this command, so type errors are caught immediately:

```
tsc --noEmit
```

On the Python side, it looks for `mypy.ini`, `pyrightconfig.json` or a `pyproject.toml` with mypy. Finding one leads it to recommend a PostToolUse mypy/pyright type-checking hook, whose purpose is to catch type errors in Python.